Pasting the relevant log line into a prompt for a Claude API troubleshooting agent removes the search that the eval was supposed to measure. Naming the failing test or the file at fault has the same effect: a pass shows only that the agent understood a supplied clue. Reviewers therefore check diagnose-or-fix prompts for investigation that has been done in advance, a check that Claude Platform's eval health checklist titles "symptom, not investigation."